Mei is a student learning Terraform on a work placement. She wants a small sample of her host company's Anthropic tunnels to see what the data looks like, and her first attempt to keep it small was to set the limit to zero. She got the whole list.

That is the documented behavior. The `max_items` argument of the `anthropic_beta_tunnels` data source, part of the Anthropic Terraform provider (public beta), sets the maximum number of items to fetch. If it is unset or 0, all items are fetched, so zero means no limit.

For a sample, Mei gives it a positive number:

```hcl
data "anthropic_beta_tunnels" "sample" {
  max_items = 3
}
```

When she later wants the full list, she can delete the line or set it back to 0.